A cautious underwriter likes the idea of AI help but does not want any figure in her model altered before she has seen the problems. Her first attempt, "review this deal", felt too open-ended.

A better prompt for Claude Cowork names the deal, lists the steps and closes with an instruction to review first:

```
Steps:
- Pull three years of financials and peer spreads from S&P Global
- Read the underwriting workbook in the deal folder and flag where ratios trip policy
- Tell me which assumptions in the model don't match what's in the statements
- Give me a brief I can take into Excel — cell refs, what to change, why

Show me the exceptions before I touch anything.
```

The last line puts the policy exceptions in front of her before anything changes. The prompt relies on the S&P Global connector being enabled and on Claude having the workbook or the deal folder.